`/project/` marks where the ID begins in the claude.ai URL of an upgraded project, which is the project in the new projects experience that an upgrade creates. Everything after that segment is the ID, up to any question mark. If the URL has a question mark, it and the text following it are left out. The copied value is the ID to send to the beta project tag endpoints when tagging work that runs in the upgraded project.